**Why would I make a fresh workspace for our AWS KMS key? We've got one with months of data in it, and some of our teams are on Claude Enterprise too.**

Data already in a Claude Platform workspace stays under Anthropic's key after you set up customer-managed encryption keys (CMEK). Those months of data would therefore remain encrypted by Anthropic's key, which is why a new workspace is the ideal choice. New or old, the workspace must be one that retains data.

Claude Enterprise calls for different preparation. Some features turn off or change under CMEK, so find out which ones before you begin the AWS KMS setup for those teams.